Restaurant owners who use a point-of-sale app write in during dinner service, and their messages wait until a coordinator returns from other duties to hand them out. The developer is replacing that manual step with a Claude-based router and wants to capture the improvement.

Time-to-assignment is the metric to log. It tracks how quickly tickets are assigned after being submitted, and it is useful regardless of whether a large language model (LLM) is involved. Faster assignment generally leads to quicker resolutions and improved customer satisfaction.

The developer records the gap between submission and assignment for each ticket and averages it. Best-in-class systems often achieve averages under 5 minutes. Many aim for near-instantaneous routing, which is possible with LLM implementations. Claude Haiku 5.5 (`claude-haiku-5-5`) suits the job as the fastest and most cost-effective current model.